Quick lookups, summaries written in bulk, and data sorting are the kind of short, narrowly scoped work for which Anthropic built Claude Haiku 5.5. No model in the lineup Anthropic described on November 12, 2026 was faster or cost less. Effort controls, a way to request a more careful pass without moving to a larger model, reached the Haiku line for the first time with this version. When the job is a longer analysis, Anthropic's advice is to leave Haiku 5.5 and select Claude Opus 5.5.